**`N/M cases`**

`N/M cases` labels a round that is still running on a hand-written eval or hillclimb page in the `claude-api` skill's tooling, where a hillclimb tries changes round by round against a set of eval cases. The label fits a page that lives in one file throughout the run. After each step or round finishes, the build script regenerates that same file in place, and no separate file is saved per step.